**What to configure when the customer holds the EFS storage**

Suppose you run a platform on the Claude API and one customer, rather than you, will hold the storage for Enterprise Frontier Safeguards (EFS). Three things need configuring: the bucket that the customer owns, the customer's key, and a workspace linked to that customer's user profile. An existing linked workspace on Legacy zero data retention (Legacy ZDR) can't have EFS turned on, so you create a new one and move the traffic there. If a key is in use, hold back all requests, tests included, until it's attached. Claude Platform calls this setup a customer-held bucket and key.